Every night an esports tournament platform copies its databases, and the developer would prefer that the keys used by its match-reporting agents weren't in those copies. The agents run on a self-hosted Claude Managed Agents server, which by default stores the secrets of vault credentials, the credentials its agents use, in its database.

Adding a `secret_store` section to the server's settings file changes where they go. The server then writes each new vault credential's secret to your secret manager, under a name prefix that you reserve for it, and the database keeps only a reference. For Google Cloud Secret Manager:

```yaml
secret_store:
  type: gcp_secret_manager
  project: my-project        # the project ID, not its number
  prefix: cma-server-prod--
```

AWS Secrets Manager, Azure Key Vault, and HashiCorp Vault are also supported. Choose the values once: after you remove the section or change `type`, `prefix`, or `project`, the server no longer finds earlier secrets until the old values return.